Claude Opus 5.5, a legacy model on Claude Platform, has a retirement commitment of "Not sooner than September 22, 2027". The date is a lower bound: Anthropic will not retire Claude Opus 5.5 before that day, and the wording does not say that retirement happens on it. It falls one year after the model's release on September 22, 2026.